# How to add project names to a Claude Enterprise cost report

A Usage and Cost Analytics API report grouped by claude.ai project identifies each project by its ID. Grouping by project is in beta for Claude Enterprise organizations with access to project tags. The names come from a second lookup in the Claude Enterprise Analytics API, made with the same Analytics API key that requested the report. These steps name the projects in a November 2026 report.

1. **Choose the endpoint by ID prefix.** Look at how each row's `claude_project_id` begins.

   | Prefix | Endpoint to call |
   | --- | --- |
   | `claude_proj_` | Get Chat Project Usage |
   | `chan_` (the new projects experience) | Get Project Usage |

2. **Send the date range.** Both endpoints take `starting_date` and `ending_date`. The end date is exclusive, so November needs `starting_date=2026-11-01` and `ending_date=2026-12-01`.

3. **Collect every page.** Each endpoint returns its results in pages. Repeat the request with `page` set to the previous response's `next_page`, and stop when `next_page` is `null`. The SDK and the `ant` CLI can handle this loop for you.

4. **Join on the ID.** For each report row, find the entry whose `project_id` equals the row's `claude_project_id`, then take that entry's `project_name`.

Two cases affect the finished table. First, either endpoint can leave a project without a name, so the join needs a fallback, such as printing the ID. Second, a project that was upgraded to the new projects experience can show up in the report under two IDs. That project can then occupy two rows, and anyone billing per project has to account for both.